Knitters upload PNG charts to a pattern-sharing site and ask for row-by-row instructions. The site's Rust developer has pulled in a base64 library and is about to encode each chart by hand before sending it to Claude with the question.

That step is unnecessary. Anthropic's Rust SDK (in beta) base64-encodes images itself when given raw bytes. A user message can hold an array of content blocks, so picture and text travel together:

```rust
let user = MessageParam::user([
    ImageBlockParam::from_bytes(bytes, Base64ImageSourceMediaType::Png).into(),
    ContentBlockParam::text("Write out this chart row by row."),
]);
let params = MessageCreateParams::new("claude-opus-5-6", [user], 16000);
let message = client.messages().create(&params).await?;
```

`bytes` is the uploaded file's unencoded content, and `Base64ImageSourceMediaType::Png` states its format. The `.into()` call converts the image block so that it can sit in the array beside `ContentBlockParam::text`.